Annotations in Grafana are covered by four tools in a plugin that can be added to Claude. Creating one maps to `create_annotation` and deleting one maps to `delete_annotation`. Retrieval has two tools, `get_annotations` for annotations and `get_annotation_tags` for annotation tags. The plugin that offers them is the Grafana MCP Server, described in the Claude marketplace as giving access to Grafana dashboards, datasources, alerting, and more.